`ArgumentError` is all that a Ruby cover-letter builder returns after its developer tries to make Claude's draft appear word by word. The only change was adding `stream: true` to the existing `client.messages.create` call.

That change is the cause. In the Anthropic Ruby SDK, `client.messages.create(..., stream: true)` does not start a stream; it raises `ArgumentError`. Streaming from the Claude API, meaning receiving the reply in pieces as it is generated, has a dedicated method, `client.messages.stream`:

```ruby
stream = client.messages.stream(
  model: :"claude-opus-5-6",
  max_tokens: 64000,
  messages: [{ role: "user", content: "Draft a cover letter for a florist job" }]
)

stream.text.each { |text| print(text) }
```

If the cover-letter builder later needs beta features, the streaming call becomes `client.beta.messages.stream(..., betas: [...])`, which provides the same helpers.